`for message in runner:` iterates a tool runner in Anthropic's Python SDK, and the runner handles the agentic loop for an agent on the beta browser toolset. The runner is created first with `model`, `max_tokens`, `tools` and `messages`; `browser` below is a driver instance that operates the browser.

```python
runner = client.beta.messages.tool_runner(
    model="claude-opus-5-6",
    max_tokens=1024,
    tools=[browser],
    messages=[{"role": "user", "content": "Open example.com and tell me its heading."}],
)
for message in runner:
    print(message)
```

TypeScript uses `for await (const message of runner)`.